**Prompt wording for Claude Opus 4.5 with thinking off**

*A colleague told me to strip "think" out of my Claude Opus 4.5 prompts. Superstition?*

Your colleague has a point, under one condition. When thinking is turned off, Claude Opus 4.5 is particularly sensitive to the word "think" and to its variants. This matters for chain-of-thought prompting, where you ask the model to work through a problem before giving its final answer, since such prompts tend to use that very word. Try "consider," "evaluate," or "reason through" as a substitute. A line like "Think about the tradeoffs first" could become:

```text
Evaluate the tradeoffs first, then put your final answer in <answer> tags.
```

This guidance is about Claude Opus 4.5 running with thinking off.